**An empty `availableModels` list in Claude Code**

`availableModels: []` is the empty form of Claude Code's model allowlist. It has two consequences. Named model selections are blocked, since the list permits no named model. The `enforceAvailableModels` key, which normally extends the allowlist to the Default option in the `/model` picker, has no effect while the list is empty.

```json
{
  "availableModels": []
}
```